**We started a Claude Managed Agents session with no budget, and it's doing more work than we planned. I'll just update it with a cap now, right?**

That update isn't accepted. In Claude Managed Agents (beta), a session takes a non-null `budget` only if it has a budget at that moment. One created without a budget can never gain one, so a spending cap has to be part of the session from creation.

The same rule makes removal one-way. After you pass `"budget": null` on a budgeted session, it has no budget, and you can't put one back. If you might want a limit later, keep the budget and replace its `max_list_cost` instead (in cents, "500" is $5), with a value strictly greater than the list cost already consumed.